**Help-desk reply: "Who can give me a `read:analytics` key for Claude Enterprise?"**

> I'm an organization owner, and our usage dashboard needs `read:analytics`. Can I issue the key myself?

Not in claude.ai. On an Enterprise Admin API key, the credential that manages and reports on a Claude Enterprise organization, an organization owner can select only Compliance API scopes, and only for their own organization. The primary owner can select any scope. Who to ask depends on what the dashboard covers.

**One organization.** Ask the primary owner. Access to the Claude Enterprise Analytics API has to be in place before the key is created. A key whose single scope is `read:analytics` is also called an Analytics API key.

**The whole parent organization.** A parent-level `read:analytics` key is available only with Centralized Management, and the parent needs at least one organization on the Claude Enterprise plan. A parent organization owner or admin opens the API keys page of admin.claude.com under **Identity and access**, clicks **Create key**, names the key, and selects `read:analytics` to report usage and cost across the parent.

Roles on admin.claude.com vary with the scopes. A key with Compliance API scopes takes a parent organization owner to create or delete, while a key with group scopes only can be handled by a parent organization owner or admin.

Include every scope the dashboard needs in your request, because an Enterprise Admin API key can't gain a scope once it exists. A call to an endpoint whose scope the key lacks fails with `403 Forbidden`, and the error message names the scopes that endpoint accepts.